**Who sends which header on EFS storage requests**

An Admin API request that sets up customer-owned storage on Google Cloud Storage carries a credential, an API version and a beta name. Customer-owned storage is part of Enterprise Frontier Safeguards (EFS), a beta offering, and keeps a workspace's Sealed Safety Data in a bucket in your own cloud account. Whether you or your client supplies each item depends on the client and on the kind of request.

Two kinds of request matter. External Storage requests act on Anthropic's record of your bucket. Workspace requests that set `inference_data_privacy`, such as attach and detach, act on a workspace.

| Item | cURL | `ant` CLI | Anthropic SDKs |
|---|---|---|---|
| Credential | You | Client | Client |
| `anthropic-version` | You | Client | Client |
| EFS beta header, External Storage request | You | Client | Client |
| EFS beta header, workspace request setting `inference_data_privacy` | You | You, with `--beta` | You, passed to the SDK |

In the cURL column the rule has no exceptions. All setup requests include `anthropic-version: 2026-10-21` and `anthropic-beta: efs-2026-10-01`, whatever they act on.

The CLI and the SDKs (Python, TypeScript, C#, Go, Java, PHP, Ruby and Rust) take over the first three rows. The last row is the gap. A script can run several External Storage requests without ever naming the beta, and then reach an attach request where nothing adds it. For `ant`, write `--beta efs-2026-10-01` on that command. In SDK code, supply the value `efs-2026-10-01` on that call.